# Five mistakes when tracing a failed request in a Claude Enterprise MCP tunnel

A request through an MCP tunnel has three points of failure. In checking order, they are the tunnel client's connection to Anthropic, the TLS handshake between Anthropic and the proxy, and the proxy's routing to your MCP server. The guidance below covers Helm and Docker Compose installs, and research preview tunnels on release 3.0.0 or later.

**Starting at the MCP server.** Routing to your server is the third point. Examine the connection first and the handshake second.

**Moving on because `doctor` passed.** On Docker Compose, the connection check is the `doctor` command, found in the troubleshooting case for a tunnel client that never connects. Follow the case that matches its result, and do so for a pass as well as for a failure.

**Overlooking pod readiness on Helm.** The Helm form of the connection check is to verify that each pod is Ready. A pod needs at least one connection to reach that state. Check all of the pods, because one Ready pod isn't the test.

**Looking for handshake errors in the wrong log.** The proxy reports them, so read `mcp-proxy`, not only `tunnel-client`. Watch for both messages: `tls handshake failed` and `refused inner TLS handshake`. Searching for one phrase alone misses the other.

**Giving up when the logs are empty.** Sometimes neither log shows anything for the request. That result has a next step of its own: run the organization, certificate and route checks, which belong to the troubleshooting case where adding the connector fails or no tools appear.